An owner who wants an end-of-week account of what moved, what closed, and what slipped is served by a recap preset named Friday. Looking ahead is handled by a second preset, Monday, timed for the start of the week, which delivers the complete pulse report on what is coming and what needs attention. These are the two scheduled presets of business-pulse, a skill that Anthropic includes in its Small Business plugin.